One search, 10,682 input tokens and 510 output tokens were the closing totals when Claude Opus 5.6 streamed a web-searched answer about New York weather in Anthropic's Claude Messages API example. No tokens were written to or read from the cache: `cache_creation_input_tokens` and `cache_read_input_tokens` were each 0. The search count appeared as `"server_tool_use":{"web_search_requests":1}`. A client finds all of these figures near the end of the stream, in the `usage` object of the `message_delta` event.